**The MCP protocol version and compatible updates**

The protocol version of the Model Context Protocol (MCP), a date string in the format `YYYY-MM-DD`, does not get incremented every time the protocol is updated. As long as an update maintains backwards compatibility, the version stays as it was. This rule lets MCP receive incremental improvements while preserving interoperability. The date in the version reflects only the last backwards incompatible change.